Before its lint checks can run, a robotics startup's Python build job needs one specific plugin build sitting on the runner's disk as a zip file. The engineer was about to hand-write the HTTP request and the file-writing loop.

The Python SDK already streams this download through the Plugins API, which is limited to Claude Enterprise organizations and needs an Enterprise Admin API key with the `read:plugins` scope. `with_streaming_response.download` opens the response, and `stream_to_file` writes the archive.

```python
client = anthropic.Anthropic()

plugin_id = "plugin_01Hq3vX8kZcN2mB7pR4tY9wL"
version_id = "pluginver_01Km7tL4pR9xF5sU2zV3jP6q"

with client.organization.plugins.versions.with_streaming_response.download(
    version_id,
    plugin_id=plugin_id,
) as response:
    response.stream_to_file(f"{plugin_id}_{version_id}.zip")
```

The version ID is positional and cannot be `latest`; `plugin_id` is a keyword. Building the file name from both IDs keeps it unique. The job should confirm that the zip opens before linting, since an incomplete download can still report `200`.